Customizing a cloud sandbox for an agent means using a beta feature, whichever platform hosts the work: Claude Models on Google Cloud (Anthropic managed), Claude Platform on AWS or the Claude API. That feature is Claude Managed Agents, and cloud environments are part of it. Python code reflects the beta status in its call paths, creating sandbox configurations through `client.beta.environments` and sessions through `client.beta.sessions`. The beta header to know is `managed-agents-2026-04-01`.